The 2026 State of AI Agents Report is a guide on claude.com, and its Chapter 04, titled "The path forward," is about driving AI agent adoption in 2026. The chapter covers four topics: how optimistic leaders are about the business impact of agents, which barriers stand in the way of adoption, how employees' use of time has shifted since agents were deployed, and what plans organizations have for more complex agents. Its survey results are broken out by three segments, Startups & SMBs (small and mid-sized businesses), Mid-Market and Enterprises, alongside a total.